Creating a new certificate authority (CA) for a Claude Enterprise MCP tunnel starts with a choice of key, and the recommended answer is ECDSA P-384. A CA that already has an ECDSA key meets the curve requirement if it uses a named curve from the allowed set, which consists of P-256, P-384, and P-521.